To ask Claude Opus 5.6 a single question from Ruby, write the question as a hash with `role: "user"` and a `content` string, and place that hash in an array. Identify the model with a quoted Symbol and choose a token limit such as 16000. In the Anthropic Ruby SDK, all three values go to `client.messages.create`.

```ruby
require "anthropic"

client = Anthropic::Client.new
question = { role: "user", content: "What is the capital of France?" }
message = client.messages.create(model: :"claude-opus-5-6", max_tokens: 16000, messages: [question])
```